**Q: I run second shift and our ops manager wants to try the morning plant pulse from Claude for Manufacturing. What numbers would I see in it each morning?**

The morning-plant-pulse skill starts by joining last night's planning, production and maintenance exports, and it flags the keys that do not match, sorted by class. From the joined data it computes output against plan and OEE, with the three components of OEE shown separately. Downtime is ranked two ways, once by minutes and once by frequency. Equipment losses are priced in dollars. The report also lists the exceptions that need a decision today.